Three conditions gate host execution of a custom tool in Claude Managed Agents: the event is a custom tool request, it names the tool you handle, and its permission evaluated to `allow`. Requests marked `ask` or `deny` take different handling. In this TypeScript example, `runEvalScript` stands for your own host-side function, which uses host credentials.

```ts
if (event.type === 'agent.custom_tool_use' && event.name === 'run_eval' && event.evaluated_permission === 'allow') {
  const result = await runEvalScript(event.input)
  await client.beta.sessions.events.send(session.id, {
    events: [{
      type: 'user.custom_tool_result',
      custom_tool_use_id: event.id,
      content: [{ type: 'text', text: JSON.stringify(result) }],
    }],
  })
}
```

The result is serialized into a text block and returned as a `user.custom_tool_result` event.